A property management firm drafts tenant emails with Messages API requests on Amazon Bedrock. Next it wants a maintenance coordinator built on Managed Agents, and the developer needs to see which step stalls when a repair ticket hangs. He assumes that every AWS route to Claude offers the same visibility.

The feature he needs is OpenTelemetry tracing, a vendor-neutral standard that breaks a request into steps called spans, and its coverage differs across the AWS offerings. Claude Platform on AWS covers the Messages API and Managed Agents. Amazon Bedrock and Amazon Bedrock (bedrock-runtime) list only the Messages API. Each listed API is available on all models.

His tenant emails can be traced where they already run, on Amazon Bedrock. For traces of the coordinator's sessions, Claude Platform on AWS is the AWS offering that lists Managed Agents.